**Am I right that Claude for Manufacturing can treat NetSuite as authoritative for some data and our MES export as authoritative for other data?**

Yes. The Source of truth line in the plugin's sample `### ERP scope` section is recorded per entity, where an entity is a kind of data such as items, sales orders or work orders. Different entities can therefore come from different sources within the same plant profile. The sample shows exactly that split:

```markdown
- **Source of truth:** items, sales orders - NetSuite connector; work orders -
  MES export
```

In that example, items and sales orders come from the NetSuite connector, the live connection to the ERP, and work orders come from an MES export. The sample lives in `erp-scope.md`, a reference file of the `onboarding` skill.